After the event loop over a Claude stream exits, one step remains in the Claude API Go SDK's streaming pattern: the error check. A function that streams with `client.Messages.NewStreaming` and returns failures to its caller puts that check directly below the closing brace of `for stream.Next()`. The error value comes from calling `stream.Err()`, and a non-nil result is the streaming error.

```go
stream := client.Messages.NewStreaming(ctx, params)
defer stream.Close()

for stream.Next() {
    _ = stream.Current()
}
if err := stream.Err(); err != nil {
    return err
}
return nil
```